# The Order of File Operations Around a Managed Agents Session

Timing matters at both ends of a Claude Managed Agents session. In the TypeScript SDK, one beta namespace, `client.beta.files`, covers both ends: `upload` supplies the inputs, and `list` with `download` brings back what the agent wrote to `/mnt/session/outputs/`.

**Before the session exists.** The upload comes first, because the session needs the resulting ID. The `file` parameter accepts a Node read stream.

```typescript
import fs from "fs";

const file = await client.beta.files.upload({
  file: fs.createReadStream("data.csv"),
});
```

**At creation.** The session mounts the upload through an entry in `resources` such as `{ type: "file", file_id: file.id, mount_path: "/data.csv" }`.

**Just after the session goes idle.** The event `session.status_idle` can arrive before the outputs are indexed. The gap is roughly 1-3 seconds, so a listing made immediately may be empty and deserves one or two retries.

**Once the files are listed.** Each downloadable file is fetched, turned into a buffer and written to disk:

```typescript
const outDir = `session_files/${session.id}`;
fs.mkdirSync(outDir, { recursive: true });

const files = await client.beta.files.list({
  scope_id: session.id,
  betas: ["managed-agents-2026-04-01"],
});
for (const f of files.data) {
  if (!f.downloadable) continue;
  const resp = await client.beta.files.download(f.id);
  const buffer = Buffer.from(await resp.arrayBuffer());
  fs.writeFileSync(`${outDir}/${f.id}`, buffer);
}
```

The `continue` line is there because the list also holds the files that were mounted as inputs. The destination is built from `f.id`, since `f.filename` is untrusted and must not serve as a path.